Someone browsing the Engineering or Code categories of the Claude marketplace for architecture material on NumPy/Numba JIT, SciPy, Dask, Ray and Celery+Redis task dispatch will find a plugin whose tagline reads "Arch: NumPy/Numba JIT, SciPy, Dask, Ray, Celery+Redis task dispatch". That plugin is called Pyvar Arch Compute.